# Schema note: why we keep every `connection_id`

**Proposal under discussion.** Drop the `connection_id` column, since one revocation call with `user_profile_id` ends all of our app's connections on a profile.

**Decision.** Keep it. In Claude Platform OAuth (beta, subject to change), the `ocon_` ID comes back only from the `authorization_code` grant of a `billing:attribution` connection, and two recovery procedures at `https://auth.claude.com/v1/oauth/revoke` depend on it.

*Large profiles.* If a user profile holds too many connections for one request, revoking by `user_profile_id` is refused with `invalid_request`. The refusal isn't necessarily clean, because some connections might already have ended. The remedy is to end the rest individually by `connection_id`.

*Late retries.* After a `503`, which marks an unfinished request, the two parameters age differently:

| Parameter | Retry window | After the window |
| --- | --- | --- |
| `connection_id` | Any time | Not applicable |
| `user_profile_id` | One day | Ends active connections, but leaves what remains of connections the failed call ended, such as OAuth tokens |

Sending each stored `connection_id` revokes those remains.

**Consequences for the worker.** The fallback makes one request per connection. Adding a `connection_id` next to the `user_profile_id` in a single request doesn't work: the endpoint takes exactly one of `token`, `connection_id` and `user_profile_id`, and answers `invalid_request` to none or several. It gives the same error for a malformed ID or for a credential placed in the URL query string, so the worker logs `error_description` to help tell these apart from the too-many-connections case. An `unauthorized_client` reply stops the fallback, since it says the app isn't set up for the request. That goes to Anthropic support or our Anthropic account team.